**Q: How does `drive.py` in the computer-use-demo know the agent loop is done?**

It watches Streamlit's status widget, which is present while the script, and so the sampling loop, is running. The Playwright script in the `verify` skill of Anthropic's claude-quickstarts demo stops waiting when the widget is gone, at least two chat messages exist, and the widget is still absent four seconds later. Otherwise it stops when the deadline passes.

```python
while time.time() < deadline:
    running = page.locator("[data-testid='stStatusWidget']").count() > 0
    msgs = page.locator("[data-testid='stChatMessage']").count()
    log(f"running={running} chat_messages={msgs}")
    if not running and msgs >= 2:
        time.sleep(4)
        if page.locator("[data-testid='stStatusWidget']").count() == 0:
            break
    time.sleep(5)
```